# Exercise: predict the apply for a Claude Tag channel that is already set up

**Setting.** A team uses Anthropic's Terraform provider with the Claude Tag API (beta, Claude Enterprise organizations only). It is replacing an `anthropic_beta_claude_tag_slack_channel` resource by editing `slack`. The destination channel is already set up, and it stores a restricted runner pool. The block's settings are:

```hcl
settings = {
  enabled = false
}
```

**Question.** How does Terraform treat the destination's settings, and what should change first?

**Answer.** An edit to `slack` is a replacement that reaches two channels. The old one is removed from Claude Tag, which can't be undone. The destination, being already set up, is handled like any first apply, where Terraform clears settings that the block omits.

One omitted setting here is `environment_id`, which holds the pool's ID. An apply that would clear or change a restricted pool's ID fails with `runner_pool_restricted`, and none of that resource's changes are stored. First applies get no exemption, and neither does `settings = {}`.

**Fix.** Look up the destination with the channel data source, read `settings.environment_id`, and declare the `ccpool_` ID that it returns:

```hcl
settings = {
  enabled        = false
  environment_id = "ccpool_..."
}
```

This block still omits `instructions`, `model` and `guest_policy`, so the apply clears any values stored for them.

**Follow-up.** Suppose an organization owner moves a managed channel or workspace onto a restricted pool later on. Every apply then fails until `environment_id` names that pool. Workspaces follow the same rule, and the workspace data source returns the ID in the same field.